# Two mcpdo commands racing to start the daemon

Because the mcpdo daemon in MCP Inspector v2 launches on the first command that needs it, two commands run at the same moment may both try to start one. Only a single daemon comes out of that race. Later starts cannot displace a daemon that is still alive, although the leftover claim of one that died is cleared for reuse. The mechanism is an exclusive `O_EXCL` lock on the file `mcpdod.lock`.